“This account is already linked somewhere else” reflects a rule of Claude Platform's Verification Portal: a cloud account has one link location at a time. Because of that rule, another attempt gets you nowhere. Find out first whether a different organization of yours holds the link. If the account should move, your account team or Anthropic support has to be contacted.